**Where should the tool name in an MCP `configs` entry come from? I've been copying names out of my MCP server's code.**

Take them from the AgentCore Gateway's tool list instead. In Claude Managed Agents on Amazon Bedrock (beta), the gateway sets the names, in the form `<target>___<tool>`, and a `configs` entry (C#, Go: `Configs`) applies only when it has that exact name. An entry for `search_tickets` has no effect on a tool that the gateway lists as `tickets___search_tickets`.

With a mismatched name, the tool follows the toolset's `default_config` (Java, PHP: `defaultConfig`; C#, Go: `DefaultConfig`). Reading the agent back won't reveal the mismatch, because the entry still shows in the response. Compare each entry's name with the gateway's list.